**Q: My plugin `command` sources stopped running in the background after I set `CLAUDE_CODE_DISABLE_NONESSENTIAL_TRAFFIC=1`. Those are local commands, not network calls, so isn't this a bug in Claude Code?**

It's intended behavior. You're right that background runs of plugin `command` sources are local commands rather than network traffic. Claude Code stops them under this environment variable anyway, because they can trigger dependency installs.

To get the background runs back, unset `CLAUDE_CODE_DISABLE_NONESSENTIAL_TRAFFIC`. Changing it to `0` or `false` doesn't work, as any non-empty value keeps it in effect. Unsetting it also allows the nonessential traffic again, including auto-updates, telemetry, and error reporting.